A veterinary booking platform stores its largest customer's retained data in that customer's own Amazon S3 bucket, and the customer's cloud engineer asks which Anthropic role can wipe media for good, and how far it reaches. With Enterprise Frontier Safeguards (EFS) on Claude Platform, the answer is in the review copy of the seven-role Terraform setup file for a customer-held bucket. The media-erasure role carries a policy named `anthropic-media-erasure` with exactly two statements. `ListMediaVersions` allows `s3:ListBucketVersions` where the prefix matches `media/*` or `safeguards-data/media/*`. `HardDeleteMediaVersions` allows `s3:DeleteObjectVersion` on objects under those same two prefixes.

```hcl
{
  Sid      = "HardDeleteMediaVersions"
  Effect   = "Allow"
  Action   = "s3:DeleteObjectVersion"
  Resource = ["${local.bucket_arn}/media/*", "${local.bucket_arn}/safeguards-data/media/*"]
},
```

No KMS statement appears in this policy, so it grants nothing on the bucket's encryption key. The developer can tell the engineer that the policy lists and permanently deletes media versions, and does nothing else.